**Q: Did Anthropic publish something about how JetBrains uses Claude Fable 5? Who was interviewed, and what did they talk about?**

Yes. On August 13, 2026, Anthropic published an interview on claude.com titled "Securing the frontier: How JetBrains evaluates and deploys Claude Fable 5." The person interviewed was Vladislav Tankov, whom the article introduces both as JetBrains Agent Systems CTO and as CTO at JetBrains. The conversation covered three main subjects: how JetBrains evaluates frontier models against its private code repositories, when Tankov's team chooses Claude Fable 5 over other models, and how he thinks about safeguards and data retention when working with frontier models.